The message icon in the Claude Help Center sits in the bottom right, and clicking it is a way to contact Anthropic's Support team. It is available to users who need further assistance with a Claude API connection error, for example after they have checked their firewall rules and network restrictions and have confirmed that no VPN was in use during the request.